**How do I get rid of a telemetry destination my organization no longer uses? Is there an API call for that?**

Yes. The Claude API has a Delete a Telemetry Destination endpoint, and you call it with the HTTP `DELETE` method:

```
DELETE /v1/organizations/telemetry_destinations/{destination_id}
```

Replace `{destination_id}` with the ID of the destination you want gone, which starts with `tdst_`. A telemetry destination is a place the Claude API sends spans to, and each one has a list of the workspaces it covers. This single call removes both the destination and that workspace list. Check the ID before you send the request, because a deleted destination can't be read, listed, or restored afterward.